Kofi starts long tasks in Claude Code and walks away. Often he returns to find work paused on a pop-up from his ticketing integration, asking the same question he always answers identically.

The integration is an MCP server, and the pop-up is an elicitation: the server requesting user input mid-task. Claude Code shows an interactive dialog for this by default. An `Elicitation` hook, a handler that runs on such requests, can intercept one and respond programmatically, skipping the dialog entirely. The matcher is compared with the MCP server name:

```json
{
  "hooks": {
    "Elicitation": [
      {
        "matcher": "my-mcp-server",
        "hooks": [
          { "type": "command", "command": "./answer.sh" }
        ]
      }
    ]
  }
}
```

To respond, the script exits 0 and prints a `hookSpecificOutput` object whose `action` is `accept`, `decline` or `cancel`. Exiting 0 with no output leaves the request to the dialog.